A genealogy website uses Python and Claude to turn census rows into short family stories. Its developer has been pasting the credential into a constant at the top of a committed file, and the same value has been in use since launch.

A Developer API key, the secret created in the Claude Console for calling Claude, has three places it must never go: source control, client-side code and prompts. Its home is a secrets manager, and it should be rotated on a schedule. The service loads the value at run time and hands it to the Python SDK through the `api_key` argument:

```python
client = Anthropic(api_key=key_from_your_secrets_manager)
```

Here `key_from_your_secrets_manager` holds whatever the service fetched. If the developer thinks that the committed key has leaked, it should be disabled or deleted on the Console's API keys page.